**Fixing audio connection timing in Zoom Video SDK Windows code**

Audio should start once the session has been joined, according to the Zoom plugin's production quality review, which attributes this approach to the Zoom docs. The review found the timing issue in two places among the Zoom Video SDK Windows samples: the Win32 project and the C++/CLI Wrapper. Both connected audio during join. The change moves the `startAudio()` call into the `onSessionJoin` callback and flips one setting, `sessionContext.audioOption.connect`:

```cpp
// Current (all samples)
sessionContext.audioOption.connect = true;

// Recommended per Zoom docs
sessionContext.audioOption.connect = false;
// Then call startAudio() in onSessionJoin callback
```